# Worked example: a developer moves Code work with a Claude Desktop on 3P export

Priya uses Claude Desktop on third-party (3P) on Windows and is moving to a new Windows laptop by exporting her data to a zip file. Both devices run 4.23118.0 or later. She sorts her work by what the export does with it.

**Code sessions in local repositories.** These move, and so do her Code scheduled tasks. Before she imports, she copies the repository folders to the new laptop and trusts them. A specification she had attached to one session doesn't travel, so she attaches it again afterward.

**A session on a mapped network drive.** On Windows, Code sessions and Code scheduled tasks with a folder on such a drive are left out.

**Sessions on an SSH host and in Windows Subsystem for Linux (WSL).** These don't move either. The zip file can hold copies of their conversations, and when the import brings one in, Priya gets a session on the new laptop with no connection to the host or to WSL.

**Claude Code in the terminal.** Sessions that she started in a terminal are outside the export, along with Claude Code's own settings and plugins.

**Skills, plugins, and scheduled tasks.** The skills she saved, the plugins she uploaded, and her scheduled tasks arrive turned off, and she turns on the ones she still wants. She disables each scheduled task on the old laptop first so that it doesn't run on both. One plugin is missing: she had uploaded it in the **Code** tab on a version before 4.23118.0, so she uploads it again.